athletedata is a plugin listed in the Claude marketplace on claude.com. Its listing describes it as "Your AI fitness coach inside Claude" and names five groups of intended users: runners, cyclists, triathletes, HYROX athletes and strength athletes. The plugin connects a user's fitness apps so that Claude can read that person's training and act on it.